**Automation types in claude-automation-recommender**

The `claude-automation-recommender` skill, part of Anthropic's claude-code-setup plugin, describes what each of five Claude Code automation types is best for:

- **Hooks**: automatic actions on tool events (format on save, lint, block edits).
- **Subagents**: specialized reviewers or analyzers that run in parallel.
- **Skills**: packaged expertise, workflows and repeatable tasks, invoked by Claude or by the user via `/skill-name`.
- **Plugins**: collections of skills that can be installed.
- **MCP servers**: external tool integrations, such as databases, APIs, browsers and docs.